**Seeing Claude Code's model requests from a mod**

A mod that needs to observe requests Claude Code sends on its own behalf, model requests among them, can do so from v2.1.321 of Claude Code onward. One exception applies: if the built-in guard is loaded and the mod doesn't count as the organization's, these events never reach the hook. To tell such a request apart from a mod's `$.http.fetch` call, check whether `next.origin` equals `{ plugin: 'engine', tier: 'core' }`. The event to hook is `http.fetch`.